Hana, a junior DevOps engineer at a publishing firm, has been asked to register the firm's cloud encryption key with its Anthropic organization through Terraform. She wants to know the minimum she must write and what she can add.

The Anthropic Terraform provider's `anthropic_external_key` resource has exactly one required argument, `provider_config`. It carries the KMS provider identity and auth coordinates, through the optional nested attributes `aws`, `azure` and `gcp`. Three top-level arguments are optional: `display_name`, a human-friendly display name; `geo`, the data residency geo, where only `us` is supported; and `user_profile_id`, which binds the key to a user profile representing one of the organization's customers.

```terraform
resource "anthropic_external_key" "example_external_key" {
  display_name = "Publishing key"
  geo          = "us"
  provider_config = {
    aws = {
      kms_arn = "arn:aws:kms:us-east-1:111122223333:key/abcd1234-5678-90ab-cdef-000011112222"
    }
  }
}
```

The ARN shown is a sample value.